A backend developer building a bug-review pipeline pasted the same agent settings into every stage. Now the last stage, which only turns finished text into JSON, still has a working directory and file access it never uses. The Claude Cookbook vulnerability detection agent (Claude Agent SDK, Python, April 22, 2026) trims that stage down:

```python
report_options = ClaudeAgentOptions(
    model=MODEL_NAME,
    system_prompt={"type": "preset", "preset": "claude_code", "append": ENGAGEMENT_CONTEXT},
    allowed_tools=[],
)
```

The `allowed_tools` list is empty and no `cwd` is set, because the report step only reformats the triaged findings already placed in its prompt. The earlier find and triage steps do set `cwd`, since they read the target code. What stays the same across stages is `MODEL_NAME` (`"claude-opus-4-7"`) and the `claude_code` preset, which keeps Claude Code's default system prompt and appends `ENGAGEMENT_CONTEXT`, the block recording the assessment's scope and ground rules.